`json.Unmarshal` from the standard `encoding/json` package decodes tool arguments in a manual Claude Go SDK loop. Its input is `[]byte(variant.JSON.Input.Raw())`, where `variant` is the `anthropic.ToolUseBlock`, and its target is a struct whose `json` tags match the property names in the tool's schema. The step is necessary because `block.Input` holds only a `json.RawMessage`, with nothing parsed.

```go
var in struct {
    A int `json:"a"`
    B int `json:"b"`
}
if err := json.Unmarshal([]byte(variant.JSON.Input.Raw()), &in); err != nil {
    log.Fatal(err)
}
```